Inference hooks include label checks, which allow or deny uploads by Microsoft Purview sensitivity label (a file classification such as Confidential). They are the feature to use when a label should decide whether a file is accepted. Anthropic's Compliance API has a different role: its `purview_sensitivity_labels` field, in beta for Claude Enterprise organizations, reports the labels that a file had at upload.